**Q: Need to turn off an account in Claude for Government that isn't synced from our directory. Where? Reversible?**

Go to the **Users** page and open the menu on that person's card. Release 2026.11.24.1 added two actions there, **Deactivate** and **Reactivate**. Choose **Deactivate** to turn the account off, and use **Reactivate** from the same menu if the person needs the account again, so yes, there is a way back. One condition applies: these actions were added for accounts that your directory doesn't manage. The account you describe meets it, since it isn't synced from the directory.